Before rewriting the instructions for a bug-fixing bot at a mobile game studio, the lead engineer wants a number: how much better might Claude Haiku 4.5 get if pushed to seek a second opinion earlier?

The bot uses the beta advisor tool, where Haiku 4.5 is the executor doing the work and a stronger advisor model supplies guidance. Anthropic publishes an alternative system prompt block for Haiku on coding workloads. On an internal coding benchmark, a close variant of it lifted Haiku pass rates by roughly 7.5 percentage points compared with the tool's built-in default guidance.

The published wording differs from the measured one. Its Hard rule, which demands an advisor call before the first state-changing action, gained this carve-out after measurement:

```text
Read-only orientation commands (ls, cat, grep, find) are not state-changing.
```

The engineer should read 7.5 points as an approximate result for that close variant.